# How to activate a corporate launcher in Claude Code after changing settings

A corporate launcher is a script your organization requires in front of every process. Claude Code runs the processes it starts from its own binary through that script when you set `CLAUDE_CODE_PROCESS_WRAPPER` (v2.1.208 or later) or the `processWrapper` setting (v2.1.210 or later). Saving the setting doesn't affect processes that are already running, so finish the rollout with these steps.

1. **Stop the background service.** The service and every open `claude` session read the variable a single time, at startup, and go on launching unwrapped processes until they restart.

   ```bash
   claude daemon stop --any
   ```

2. **Let a wrapped service start.** The service runs on demand, so the next command that needs it, such as `claude agents`, brings up a wrapped one.
3. **Restart your open `claude` sessions.**
4. **Check the result.** Run `/status` in a session and read the Self-exec entry. It displays the resolved launch command and warns if the running background service doesn't match it. From a shell, `claude daemon status` prints the same details, and it still does so after you unset the variable, when `/status` has dropped the entry.

For machines you can't restart yourself, the first session started after the settings push retires a leftover unwrapped on-demand service automatically. Until someone starts a new session, that machine keeps its unwrapped service.

Once the launcher applies, a broken one stops work: if the script can't run, Claude Code refuses to start the process rather than running it unwrapped, and if the configured value can't be used, it refuses and reports the reason. Windows is the exception. Claude Code ignores the variable there, and processes start unwrapped.